**Briefing: PowerPoint (By Anthropic)**

**What it is.** PowerPoint (By Anthropic) is an extension listed in the Claude marketplace. It allows Claude to interact with Microsoft PowerPoint on macOS. Its listing names three kinds of work that it enables: presentation creation, slide management and content editing. The listing's one-line description reads "Control Microsoft PowerPoint with AppleScript automation".

**How it reaches PowerPoint.** The mechanism is macOS AppleScript automation, which the extension uses to control the PowerPoint application. Access is conditional on the user. Before the extension accesses Microsoft PowerPoint, the user has to give explicit permission through macOS security prompts.

**Relationship to Microsoft.** Although the extension carries the PowerPoint name and operates a Microsoft application, it is not affiliated with Microsoft Corporation, and Microsoft Corporation does not endorse it.

**What it provides.** The extension's tools, the named operations that it makes available to Claude, number 11. In the order of the marketplace listing, they are:

1. `create_presentation`
2. `open_presentation`
3. `add_slide`
4. `get_slide_content`
5. `set_slide_title`
6. `add_text_to_slide`
7. `insert_image`
8. `delete_slide`
9. `save_presentation`
10. `close_presentation`
11. `export_pdf`

The list begins with the tools that start or open a presentation, continues through those that work on slides and their content, and ends with saving, closing and PDF export.